A woman who sells handmade ceramics online pays for ads that appear beside search results on both Google and Bing. She has no time to study what rival shops advertise or to tend her campaigns every day, and she wonders whether one tool could cover both platforms.

Adspirer Search Ads, a plugin listed on the Claude marketplace at claude.com, is aimed at this job. Its listing calls it a "PPC and paid search agent for Google Ads and Microsoft Advertising (Bing Ads)." PPC means pay-per-click advertising. According to the listing, the agent does competitor ads research, then plans, launches and autonomously runs search advertising campaigns across both platforms. That addresses both of her gaps: looking at competitors and handling the ongoing work. The marketplace page has an "Add to Claude" link, which opens in a new tab.